**Cost per completed task**

Cost per completed task is the run cost divided by the number of correct answers, where run cost is the price of one model's pass through all the cases in an eval. Claude Academy's Introduction to Evals course uses it as the deciding measure when every model tested clears the accuracy floor, the minimum eval score required before using a model. In that situation, the model with the lowest figure is the one to choose.